# Worked example: tuning keyboard, voice and mouse input in Claude Code

Priya uses Claude Code in the terminal with `editorMode` already set to `"vim"`, and she is logged in with a claude.ai account. She wants three changes and makes all of them in her user file, `~/.claude/settings.json`.

**Escape without the Escape key.** She adds `vimInsertModeRemaps` with `"jj"` mapped to `"<Esc>"`, so that two-key sequence acts as Escape in INSERT mode. The setting is unset by default, and it would have no effect if `editorMode` were anything other than `"vim"`.

**Speak, release, send.** Dictation is off while `voice` is unset, and it requires a claude.ai account. She could run `/voice` and let Claude Code write the object, but she edits it herself. She leaves `mode` out, because Claude Code uses `"hold"` when `enabled` is `true` and no mode is given: she holds the dictation key while speaking and releases it to stop. Adding `autoSubmit: true` sends the prompt on release. Had she chosen `"tap"`, where one tap starts recording and another sends, `autoSubmit` would not apply.

**Steady scrolling.** She works in the fullscreen renderer, selected with `"tui": "fullscreen"`. There, `wheelScrollAccelerationEnabled` defaults to `true` and accelerates the mouse wheel during fast scrolls. Setting it to `false` gives a constant rate per wheel notch.

The finished additions:

```json
{
  "vimInsertModeRemaps": {
    "jj": "<Esc>"
  },
  "voice": {
    "enabled": true,
    "autoSubmit": true
  },
  "tui": "fullscreen",
  "wheelScrollAccelerationEnabled": false
}
```

`voice` and `wheelScrollAccelerationEnabled` are valid in any settings file. `vimInsertModeRemaps` is limited to user or managed settings.